A family with several accounts is coming in for its annual meeting, and their planner, Tobias, wants one broad look at the whole household rather than piecing it together account by account.

The `portfolio-review` skill in the BlackRock Advisor Center plugin for Claude covers this. It works on a saved portfolio, a saved household or a saved model, and it uses Advisor Center analytics to produce the review. The result comes in four sections rendered inline in the chat, with content that includes a portfolio snapshot, stress scenarios, opportunities and fund health. Because the skill reviews saved items, the household needs to be saved before Tobias asks for the review, which he then reads directly in the conversation.